**Q: If a Claude Code feature is marked "Covered" under our BAA, does that mean Anthropic is telling us we should let staff use it? I'm thinking of bypass permissions mode.**

"Covered" says one thing only: your organization's Business Associate Agreement (BAA) with Anthropic applies to that Claude Code or Cowork feature, so members can use it to process protected health information (PHI). The label appears in the tables for Claude Enterprise organizations with the HIPAA configuration applied, the setting that brings local-mode Claude Code and Cowork under the BAA.

Allowing the feature is a separate question. Whether to permit something like bypass permissions mode remains your organization's own decision, even where the BAA applies.